A wallet row headed for Tres Finance has to carry a non-empty `name`, a non-empty `identifier`, and a `parentPlatform` that appears in the `ParentPlatform` enum of the live TRES schema. Finding a bad row does not end the check: Claude is told to keep going through all the validations and record the errors against each row. These rules come from Step OC-4, "Validate Wallets", in the on-chain flow of `tres-wallets-upload`, a skill in the TRES Finance plugin for Claude Code.